Security posture results from the Compliance API, served at `GET /v1/compliance/organizations/{organization_id}/security_posture`, are computed at request time, but they can trail recent edits. The endpoint evaluates all of an organization's security controls when it is called and stamps the response with `evaluated_at`. Even so, a change from the last few minutes might not show. An `evaluated_at` value later than the time of an edit is therefore not proof that a control's entry, including its `current_value` and `status`, already reflects that edit.